**Common tools for all, extras for some**

Rafael administers Claude at an architecture firm. Everyone should have the everyday features, while a dozen project managers also need Cowork. He began drafting a full role for every possible mix of features, and the list kept growing.

For most Claude Enterprise organizations, the recommended structure is "base plus additive roles":

1. Create a "Standard Access" role with common features such as web search, memory and projects.
2. Assign every member to it through an "All Users" group.
3. Create additive roles for specific capabilities, for example a "Cowork Enabled" role that adds only Cowork.
4. Put the members who need the extra feature into an additional group tied to that role.

Because permissions are additive, the project managers keep the standard features and gain Cowork, provided these features are also enabled at the organization level.